Taking back a Slack thread reply doesn't erase it from Claude's record, and Claude never hears about the deletion. Removing an attached file from a thread Claude worked in leaves the session's copy where it was. Rewording a message Claude has read reaches Claude as a note, with the old and new versions both preserved. Claude carries on replying each time. The record that holds all of this is the Claude Tag session transcript, stored on Anthropic's side apart from Slack.